# How to Make a First Plugins API Request over Plain HTTP

The Plugins API inventories and manages the plugins in a Claude Enterprise organization. These steps set up access for a client that uses neither the SDK nor the `ant` CLI.

**1. Confirm eligibility.** The organization must be on a Claude Enterprise plan. A Claude Platform (Claude Console) organization is not eligible, nor is one with HIPAA readiness enabled.

**2. Ask the primary owner for a key.** Every endpoint requires an Enterprise Admin API key. The primary owner creates it in claude.ai by opening **Organization settings** and then **API**, which leads to `https://claude.ai/admin-settings/api-access`.

**3. Pick the scopes.** A scope determines which calls the key may make. `read:plugins` is accepted by `GET` endpoints, and `write:plugins` is accepted by `POST` and `DELETE` endpoints. A key can carry either scope or both, and two other scopes also allow reads.

**4. Store the key carefully.** Do not share it or check it into source control. The key belongs to the organization, so it keeps working after the person who created it leaves.

**5. Send the required headers.** Each request carries `x-api-key` and `anthropic-version: 2026-10-21`. This request lists the organization's plugins, with a placeholder standing in for the key:

```http
GET /v1/organizations/plugins
x-api-key: <Enterprise Admin API key>
anthropic-version: 2026-10-21
```

**6. Add a content type when sending JSON.** A request with a JSON body needs one more header:

```http
content-type: application/json
```

The listing request in step 5 has no body, so its two headers are sufficient, and a key with `read:plugins` is enough to run it.